**Stopping a session's pod on a non-GKE Kubernetes cluster**

Two objects must stay in place when you stop a self-hosted Claude Managed Agents sandbox on a Kubernetes cluster that isn't GKE: the `sandboxclaim` and the `sandbox`. The `/workspace` volume goes with them, which leaves the pod as the only thing to delete. Pause the session's own agent, resolve the session ID to a sandbox name through its claim, and remove the pod with `--grace-period=1`:

```bash
SANDBOX=$(kubectl -n cma get sandboxclaims \
  -l anthropic.com/session-id=<session_id> \
  -o jsonpath='{.items[*].status.sandbox.name}')
POD=$(kubectl -n cma get sandbox "${SANDBOX:?}" \
  -o jsonpath='{.metadata.annotations.agents\.x-k8s\.io/pod-name}')
kubectl -n cma delete pod "${POD:-${SANDBOX:?}}" --grace-period=1
```

When the pod-name annotation is empty, the last line falls back to the sandbox's name.